**Q: Which version first had the Mantle client in Anthropic's TypeScript Bedrock package, and did its authentication change afterward?**

The Bedrock Mantle client was introduced in version 0.28.0 of `@anthropic-ai/bedrock-sdk`, released on 2026-04-07. Its authentication did change in the next feature release: version 0.29.0, dated 2026-04-23, made the Mantle client use the auth header. So a project on 0.28.0 has the Mantle client as first released, from before the auth header change, and a project on a version older than 0.28.0 predates the Mantle client entirely. In the package's later release notes the name `AnthropicBedrockMantle` appears for this client.